An agent built on Claude Fable 5.1 runs a long task, and midway the developer changes the conversation or switches to another model. Whether the thinking blocks that Claude Fable 5.1 already produced remain usable in either case is the subject of preserved thinking. For writing the prompts behind this kind of long-horizon, agentic work, Anthropic offers model-specific guidance under the title "Prompting Claude Fable 5.1".